**Q: We've been defaulting everyone to a smaller model and restricting the frontier ones. Can the Claude Enterprise router stand in for those controls, and what would we gain?**

It can. Organizations can use Auto, the model router Anthropic introduced in beta for Claude Enterprise on December 14, 2026, in place of controls such as defaulting everyone to a smaller model or restricting access to frontier models. Anthropic is explicit that Auto isn't designed to cost less than those controls. What it offers, in Anthropic's account, is help directing frontier model spend to the work that benefits most, by matching each new chat to Claude Haiku 5.5, Sonnet 5.5 or Opus 5.5.